**Decision guide: when to scan, stop and rescan a codebase**

This guide follows Anthropic's May 27, 2026 advice on securing source code with Claude Opus. It refers to the find-and-fix loop, in which a threat model and a sandbox are set up and then discovery, verification, triage and patching repeat.

**Is this your first iteration on the codebase?** Run the loop multiple times. The first run typically yields the most findings. Later runs tend to return fewer, though often more complex, vulnerabilities, because the simpler ones were patched earlier.

**Are you waiting for a run with zero new findings?** Anthropic says not to expect one. Models are stochastic, and a large codebase can hold a long tail of vulnerabilities that keep trickling in even when the code has not changed. Decide when to stop from two inputs: the number of net-new findings and your risk tolerance for that system.

**Is the first iteration finished?** Continue scanning periodically, or whenever the code meaningfully changes.

**Has the underlying system changed?** Revisit the threat model and the sandbox. These two setup steps are typically done once per codebase, and a change to the system is the occasion for returning to them. The four steps that follow are the ones run repeatedly against the code.

**Where should you expect the loop to slow down?** After discovery. Anthropic's primary takeaway from working with security teams, on their own code and on open source software, was that discovery had become straightforward to parallelize and that the bottleneck had moved to verification, triage and patching.